"Migration guides" is the part of the Claude Platform documentation that helps developers move to the latest Claude models from previous Claude versions. Anthropic organizes the material by destination model, meaning the model that an application is moving to. There are four guides: a combined one for Claude Fable 5.2 and Claude Mythos 5.2, then one each for Claude Opus 5.6, Claude Sonnet 5.6 and Claude Haiku 5.5. The same page points to the API overview for detailed specifications and to the Models overview for performance comparisons.